**Finding names and emails on a spend limit increase request**

To display the people tied to a spend limit increase request, read the user details nested inside it. The example response for the Claude API's List Spend Limit Increase Requests endpoint (`GET /v1/organizations/spend_limit_increase_requests`) shows a `name`, an `email_address`, a `deleted` flag and a `user_id` such as `user_01WxYzAbCdEfGhJkMnPqRsTu`. This same set of fields appears in two places on the request, `actor` and `resolved_by`, each marked with the `type` value `"user_actor"`.